Reviewing a colleague's cleanup script, Farah notices that it commits inside a checkout where the coding session could have edited `.git/config`. The script is a `post-session` hook, which a Claude Code self-hosted runner (public beta, Team and Enterprise plans) runs after the session's process exits. Anthropic's example rescue-branch hook sends every git call through a wrapper:

```bash
g() { git -c core.fsmonitor=false -c core.hooksPath=/dev/null \
        -c commit.gpgsign=false "$@"; }
```

The `-c` overrides beat repo-local settings, so fsmonitor, hook-path and gpg-program config written by the session can't execute code with the hook's privileges. One side effect is that `-c commit.gpgsign=false` leaves the rescue commits unsigned when the runner uses `--configure-git`.

The wrapper doesn't cover everything. Repo-local `credential.helper` and `pushurl` still apply, and on a runner before v2.1.280 so does `core.sshCommand`. Farah should weigh those before giving the push a credential.